**On other platforms, I've had integrations break because the token was tied to one employee's account. Will a Claude Tag automation fail the same way once the key's creator is gone?**

It won't fail for that reason. The Claude Tag API, a beta for Claude Enterprise organizations that manages Claude's settings in Slack, uses an Enterprise Admin API key. Your primary owner creates it with the `read:claude_tag` scope, adding `write:claude_tag` if it needs to make changes. The key is the organization's property, not the individual's, and it continues to work after its creator leaves.

The same property carries a risk: the creator's departure doesn't disable a copy of the key that has spread elsewhere. Don't share the key, and keep it out of source control.